**`/advisor fable` before the usage-credits consent**

The command below normally saves Fable as Claude Code's advisor, the second model Claude consults in the deprecated advisor tool:

```
/advisor fable
```

On an account that requires consent to bill Fable usage to usage credits and hasn't accepted it, Claude Code doesn't save the choice. Picking Fable in the `/advisor` picker doesn't save it either, and the picker points to `/model fable` instead. If `advisorModel` already holds Fable, Claude Code sends requests without the advisor until the consent is accepted.